"Sounds good, let's do it" is how most threads end at the clinic where Ahmed runs the front office. Two weeks later nothing has moved, and he can't tell whom to ask about the new intake forms.

Ahmed can use Claude Cowork to turn such a thread into an entry in a decision log, the team's running record of decisions, and the wording of his prompt matters. He includes the phrase "who owns each next step with the date they committed to". Requiring both an owner and a date turns vague agreement into accountable line items that can be followed up on. The entry then lists each next step next to a person's name and the date that person committed to, which gives Ahmed something specific to check when the date arrives.